**Catching an unexpected answer between requests to Claude**

Suppose Claude is asked to sort a support ticket as a refund, technical question, or general question, and the answer is none of those. The application's code can spot this and route it to a person before any reply is drafted. Such a check, along with logging and grading of intermediate output, is possible because the task is split so that every step is a separate request. That split is what a workflow on Claude Platform provides.